`windows.sublayerGuid` is a Windows-only setting of the Anthropic Sandbox Runtime (srt), the tool that restricts filesystem and network access for processes without a container. It gives the GUID of the WFP sublayer under which the sandbox's filters were installed. Omitting it uses the compile-time default. It should be set only when enterprise tooling installed the filters under a custom sublayer.